**Briefing: how browser tool types are organized in the Claude Messages API**

The Claude Messages API describes its browser tools through families of types with matching names. `right_click` and `screenshot` show the pattern.

**Input types** describe what a call does. `BrowserRightClickInput` belongs to `right_click`, which performs a right-click either on an element identified by reference or at a coordinate in the viewport. `BrowserScreenshotInput` belongs to `screenshot`, which captures the browser viewport in its current state.

**Config types** hold per-tool config overrides. `BrowserRightClickConfig` serves `right_click`, `BrowserScreenshotConfig` serves `screenshot`, and `BrowserReadPageConfig` serves `read_page`, the tool that returns a page's accessibility tree.

**Tool-use block types** represent the call itself. `BrowserRightClickToolUseBlock`, `BrowserScreenshotToolUseBlock`, `BrowserReadPageToolUseBlock` and `BrowserReadNetworkToolUseBlock` all carry six fields:

- `type`, with the value `"tool_use"`
- `id`, a string following the pattern `^[a-zA-Z0-9_-]+$`
- `caller`, a `ToolUseCaller`
- `input`, typed for the specific tool
- `name`, which is `"right_click"`, `"screenshot"`, `"read_page"` or `"read_network"` according to the block
- `toolset_name`, with the value `"browser"`

Of these fields, `caller` identifies the origin of the call. It states which party invoked the tool, and there are two possibilities: the model made the call directly, or a server tool made it on the model's behalf.